**Pocket card: Python names, optional keys and models for Claude search results**

*What it covers.* A `search_result` block delivers a passage of your own content to Claude with a `source` and `title` for citation.

*Types in the Python SDK.* Import these from `anthropic.types`:

- `SearchResultBlockParam` builds one search result.
- `TextBlockParam` builds one text item in a result's `content`.
- `ToolResultBlockParam` wraps a tool's reply.
- `MessageParam` types the conversation, as in `messages: list[MessageParam]`.

When a custom tool supplies the results, a list of `SearchResultBlockParam` objects is itself the tool result's `content`. In this line, `tool_use` is Claude's tool call block and `results` is that list:

```python
ToolResultBlockParam(type="tool_result", tool_use_id=tool_use.id, content=results)
```

*Optional keys.* A block has exactly two. One is `citations`, with its boolean `enabled`. The other is `cache_control`, an object that holds cache control settings, for example `{"type": "ephemeral"}`.

*Models, by version number.*

- 4.5: claude-haiku-4-5-20251001, claude-opus-4-5-20251101
- 4.6: claude-opus-4-6, claude-sonnet-4-6
- 4.7 and 4.8: claude-opus-4-7, claude-opus-4-8
- 5: claude-opus-5, claude-sonnet-5, claude-fable-5, claude-mythos-5
- 5.1: claude-fable-5-1, claude-mythos-5-1
- 5.2: claude-fable-5-2, claude-mythos-5-2
- 5.5: claude-opus-5-5, claude-sonnet-5-5, claude-haiku-5-5
- 5.6: claude-opus-5-6, claude-sonnet-5-6
- Preview: claude-mythos-preview

Pass one of these IDs as `model` in `client.messages.create` when the request contains search results, for instance `model="claude-opus-5-6"`.